A board-game café unlinked a rules-explainer app by mistake and asks to come back. The developer's first instinct is to create a new record for the café and start over.

That isn't needed. The app uses Linked billing, the beta Claude Platform feature in which a customer approves an app and their Claude organization pays for its usage. When a connection ends, the app still exists, and no new connection replaces it, the customer's profile reads **Unlinked** on the developer's User profiles page. That label lets the developer confirm the café's state, which matters because Anthropic sends the developer no webhook event or email about an unlink. The developer can then link the café again with the same profile.